**Q: While I'm pulling my memory out of my old AI service to move it to Claude, can I keep my own copy as a file?**

Yes, provided your current service supports generating files. When you export your memory, you can also ask that service to produce it as a Markdown file and save the file for your records. The file is an extra copy for you. The import into Claude works by pasting the exported text into the import flow's text box and clicking "Add to memory." Memory imports are available on Free, Pro, Max, Ultra, Team, and Enterprise plans on the web and Claude Desktop, and they're still experimental.